Auto mode, one of Claude Code's permission modes, became the starting mode for more sessions in version 2.1.283 (September 25, 2026). That release changed interactive sessions on third-party providers, and interactive sessions with telemetry off, to start in auto mode when no permission mode was configured. The `permissions.defaultMode` setting still overrode the change. Version 2.1.284 (September 28, 2026) then made interactive terminal and VS Code sessions start in auto mode on every plan and provider, with the same override.